# Worked Example: A Size Limit Driven by a JSON File

Pattern 10 in the hook-development skill of plugin-dev, a toolkit for Claude Code plugins in Anthropic's claude-plugins-official repository, is called "Configuration-Driven Hooks." A hook script following it takes its behavior from a JSON configuration file. The example script is:

```bash
#!/bin/bash
CONFIG_FILE="$CLAUDE_PROJECT_DIR/.claude/my-plugin.local.json"

# Read configuration
if [ -f "$CONFIG_FILE" ]; then
  strict_mode=$(jq -r '.strictMode // false' "$CONFIG_FILE")
  max_file_size=$(jq -r '.maxFileSize // 1000000' "$CONFIG_FILE")
else
  # Defaults
  strict_mode=false
  max_file_size=1000000
fi

# Skip if not in strict mode
if [ "$strict_mode" != "true" ]; then
  exit 0
fi

# Apply configured limits
input=$(cat)
file_size=$(echo "$input" | jq -r '.tool_input.content | length')

if [ "$file_size" -gt "$max_file_size" ]; then
  echo '{"decision": "deny", "reason": "File exceeds configured size limit"}' >&2
  exit 2
fi
```

The sample configuration that accompanies it:

```json
{
  "strictMode": true,
  "maxFileSize": 500000,
  "allowedPaths": ["/tmp", "/home/user/projects"]
}
```

Suppose the hook input carries content of length 600000.

1. The file exists, so jq reads both settings. The `//` operator supplies fallbacks of `false` and `1000000`, but neither is needed: `strict_mode` becomes `true` and `max_file_size` becomes `500000`.
2. Strict mode is on, so the early `exit 0` is passed over.
3. The script reads the input and measures `.tool_input.content`, getting 600000.
4. Since 600000 is greater than 500000, the deny message goes to stderr and the script ends with `exit 2`.

The third key, `allowedPaths`, plays no part, because the script reads only `strictMode` and `maxFileSize`.

Now delete the configuration file and repeat. The `else` branch sets `strict_mode=false` and `max_file_size=1000000`, and the script exits with 0 before measuring anything.